**Q: How does the law-student plugin's flashcards skill know my classes and what cards I already have?**

It reads files at the start. The flashcards skill in Anthropic's anthropics/claude-for-legal repository first loads the plugin's configuration file, which gives it your current classes, weak subjects and outline locations:

```
~/.claude/plugins/config/claude-for-legal/law-student/CLAUDE.md
```

If a deck already exists for the subject, the skill loads that too, so the build is incremental:

```
~/.claude/plugins/config/claude-for-legal/law-student/flashcards/[subject]/cards.md
```

Finally, it takes in any material you supply yourself, such as an outline path, notes or a casebook excerpt. That last input applies only when you give one.